**Catching a missing provider key before the API call**

A missing key for a SaaS (hosted) model provider is reported with a clear error message, and the check takes place before any API call goes out. This validate-first handling of provider credentials is a feature of GoodMem, according to its entry in the Claude plugin marketplace, where it is offered as memory infrastructure for AI agents.